**Giving Claude Desktop on 3P access to GitHub**

An administrator who wants people to work with GitHub in Claude Desktop on 3P (third-party) can use a connector that already ships with the app. The in-app configuration window lists the choice under the label **GitHub**. In managed configuration, the same choice is an entry in the `managedMcpServers` key whose `server` field is `github`, with no transport set on that entry.